**I assumed that using Claude through Microsoft Foundry keeps Anthropic out of the picture entirely, as long as we choose the Azure option. Right?**

No. Microsoft Foundry offers Claude models in two hosting options, Hosted on Azure and Hosted on Anthropic, and you select one when you configure the model deployment in Microsoft Foundry. Whichever you pick, Anthropic operates the Claude models and handles conversation data as an independent processor for Microsoft. Anthropic's data use terms also apply to your use of Claude through Microsoft Foundry. So if you point Claude Desktop on third-party (3P), the mode that sends inference to a provider you configure, at a Foundry deployment, Anthropic is involved under both hosting options.